Raising a Claude app's score above its baseline takes an eval to measure against, and `/claude-api build-eval` supplies both the eval and that first number. Building the eval does not itself improve the app; climbing from the baseline is a separate job with its own workflow in the claude-api skill. A user who wanted the eval in order to hill-climb on it continues with `/claude-api hillclimb`.